A software architect is designing an automation product and has to decide whether to hard-code each step or let a language model work out the steps itself. Tasklet, a startup built on the Claude Platform, faced the same decision and deliberately let the model reason through the workflow instead of constraining it with predefined logic. Andrew Lee, Tasklet's CEO and a co-founder of Firebase, put the question this way: "What if the workflow goes away and you just let the agent reason about what to do?" He also named the usual objection and his answer to it. "The argument in the past was that this approach isn't reliable enough because the models aren't smart enough," Lee said. "But the models are smart enough now." That judgment is Lee's, as quoted in Anthropic's case study on Tasklet.